**Which setting should a bike repair chat give up?**

A bicycle shop's diagnostic chat runs with thinking off and adjusts `output_config.effort` from turn to turn: low for greetings, `max` for a mysterious drivetrain noise. Its Claude model limits effort while thinking is off, so the Claude API returns 400 errors both for the `max` level and for the mid-conversation changes.

The same pair of fixes resolves both errors, and the developer picks one:

- **Thinking stays off:** choose one effort level, `high` or below, and keep it for the whole conversation.
- **Higher or changing effort:** omit the `thinking` field (`Thinking` in the C# and Go SDKs), or send adaptive thinking explicitly.

The shop wants `max` for hard cases, so it takes the second route:

```json
{
  "thinking": {"type": "adaptive"},
  "output_config": {"effort": "max"}
}
```

Sending `"enabled"` would not turn thinking on, because these models reject it.